Thinking off, in the Claude Messages API, means that Claude skips its reasoning step and goes straight to answering the request. The gain is time and tokens on short, routine work. The cost is lower quality whenever a task has several steps. Not every model permits it: Claude Sonnet 5.5 and Claude Haiku 5.5 are among those that do, while many others refuse. Before removing thinking, a developer should try a lower effort level, which is the better first step.